A product marketer at a software startup has just linked his notebook to Claude and is staring at an empty chat box, unsure how to phrase a first request. His notebook is Mem, and its listing in the Claude Marketplace offers three example prompts.

The first pairs a search with research: "Search my notes for pricing strategy and validate our thinking with research." The second saves a conversation and files it: "Create a note from this chat and add it to our GTM collection." The third gathers work that is still outstanding: "List all open tasks from this week's notes and add to my to-do list."

All three are ordinary sentences, since the listing presents Mem as something a user operates simply by asking Claude. The marketer has a pricing review on Thursday, so he begins with the first prompt exactly as written.